No local proxy and no additional process are needed to connect AI tools to OpenText delivery products over the Model Context Protocol (MCP), because the server sits directly inside the product. That claim comes from the Claude marketplace entry for the plugin that offers this connection, OpenText SDP, which the entry identifies as the official MCP server for OpenText delivery products.